**Q: I've got a new prospect and know almost nothing about the company or the person I'm emailing. Is there a skill in Claude Cowork for digging into them, separate from meeting prep?**

Use `/account-research`, which is part of the Sales plugin for Claude Cowork. It researches a company or a person and returns actionable sales intel. It sits next to `/call-prep` in the same plugin, and the two do different jobs: `/account-research` is for learning about an organization or individual, while `/call-prep` prepares you for a specific sales call with account context, attendee research and a suggested agenda. To learn about a new prospect, start with `/account-research`.